**Q: Once I look up a Bundle's Slack attachment with the Anthropic Terraform provider, what information do I get back? I'd like to know what I can reference elsewhere in my config.**

The `anthropic_beta_claude_tag_bundle_target` data source in `anthropics/anthropic` represents one Bundle attached to one Slack channel or workspace, an attachment called a Bundle Target. It has five read-only attributes, all Strings:

- `created_at`: the time the Bundle was attached.
- `id`: the Bundle Target's identifier, starting with `btgt_`.
- `slack_channel_id`: the identifier of the Slack channel the Bundle is attached to, starting with `slch_`.
- `slack_workspace_id`: the identifier of the Slack workspace the Bundle is attached to, starting with `slws_`.
- `type`: either "slack_channel" or "slack_workspace".

`created_at` records the time of attachment, not the time the Bundle was created.